Several employees at a retailer say the company login for Claude stopped working on Monday. The identity administrator suspects that a setting was changed and wants a timeline. Claude Enterprise audit logs record changes to SSO (single sign-on) and to JIT provisioning as events.

`org_sso_add_initiated` marks an attempt to add SSO for the organization. `org_sso_toggled` marks SSO connections being toggled, and its event info `sso_enforced` says whether SSO is enforced. `org_jit_toggled` marks JIT being toggled, with `jit_provisioning_enabled` showing whether it is enabled.

Three events apply to the `sso_connection` entity: `org_sso_connection_activated`, `org_sso_connection_deactivated` and `org_sso_connection_deleted`. The administrator filters for these six names and sorts by `created_at`, the time each log was written, to see what changed around Monday.